"Who gets to look at our patients' charts?" a hospital records manager asks after hearing that his institution will host a study sponsored by the National Institutes of Health (NIH). Section 10.1.9 of the NIH/FDA Phase 2 and 3 clinical trial protocol template, kept in Anthropic's anthropics/healthcare repository for the clinical-trial-protocol skill, addresses this. As part of taking part in an NIH-sponsored or NIH-affiliated study, each site will permit authorized representatives of the NIH, the sponsor and regulatory agencies to examine clinical records. They may also copy those records, but only when applicable law permits it. The stated purposes are quality assurance reviews, audits, and evaluation of the study's safety, progress and data validity. The template also instructs protocol authors to describe who will have access to records.